**Which Claude Compliance API event fires when org settings change?**

Look for `claude_organization_settings_updated`, the activity type that records that organization settings were updated. It is one of the values accepted by the optional `activity_types[]` filter on the endpoint that lists compliance activities for your tenant:

```
GET /v1/compliance/activities?activity_types[]=claude_organization_settings_updated
```

The results are paginated, and a page can be shorter than `limit` while `has_more` is still `true`, so continue until `has_more` is `false`. When you use `activity_types[]`, leave out `exclude_activity_types[]`, since the two filters cannot be combined.